**`latencyMs` and `errorLatencyMs` in the MCP Inspector**

`latencyMs` in an MCP Inspector load-test summary describes the latency of successful calls only, and `errorLatencyMs` describes the latency of failed calls only. Both are measured per call on the client side, in milliseconds. The split prevents failures that return instantly from making a struggling server look fast. When one group has no calls, its field is `null`; a run in which nothing failed, for instance, has:

```json
"errorLatencyMs": null
```